**Q: I assumed the idle clock pauses while cleanup is disabled. We've had it off for three weeks since rolling back self-hosted Claude Managed Agents, so sessions get a fresh 7 days when I restore the limit, correct?**

The clock doesn't pause. Days with idle cleanup turned off still count as idle time. A session that has sat untouched for those three weeks is already past a 7-day limit, and you can lose its `/workspace` files within minutes of applying that limit. The same goes for every other session that's past it.

Copy the files that you want to keep before you change the setting. Also confirm that it's time to turn cleanup on: it stays off while you run 0.17.x or earlier, and until your usual idle limit has passed since any database restore.